A careers adviser is collecting examples of what self-taught students do after winning a coding contest. Adam Hnaien fits. He is a self-taught engineering student experienced with Claude Code and multi-agent workflows, and he co-built ARIA, the factory-maintenance system that won the Best Use of Claude Managed Agents prize at Anthropic's Built with Opus 4.7 hackathon.

Anthropic's June 15, 2026 article on the winners gave his plan: to continue exploring opportunities in industrial agentic AI and to use the API credits to continue building and experimenting. That direction follows his background. He has on-the-floor industrial experience, met teammate Idriss Benguezzou in the hackathon's teammate-finding Discord channel, and took on ARIA's UX, visual language and constellation concept.